Sofia is testing an MCP server hosted in the cloud that is supposed to push event notifications back to her. She runs the MCP Inspector on her laptop, and no deliveries ever arrive.

The MCP Inspector's Events webhook receiver is a `POST /webhooks/events` route on the UI listener. Its address defaults to `http://<bind host>:<CLIENT_PORT>/webhooks/events`, which with default settings means `127.0.0.1` and port `6274`. A remote server usually cannot reach that address.

Sofia needs a tunnel or reverse proxy that she runs herself, and she gives its public base URL to the web backend in `MCP_WEBHOOK_PUBLIC_ADDRESS`:

```bash
MCP_WEBHOOK_PUBLIC_ADDRESS="https://tunnel.example.com" mcp-inspector --web
```

The Inspector appends `/webhooks/events` unless the value already ends in it, so the receiver's public address becomes `https://tunnel.example.com/webhooks/events`.